Splitting tenants' uploaded Agent Skills into several workspaces inside a single Google Cloud project does not restrict who may read, use or manage those workspaces' resources. Access is decided by Google Cloud IAM, and a role covers all of the project's workspaces together, with no narrowing to one of them. This is the access behavior of Claude Models on Google Cloud (Anthropic managed).